Four version strings identify the web fetch tool on Claude Platform, and all four are available:

- `web_fetch_20260318`, the latest: dynamic filtering, with response inclusion control added for agentic workflows.
- `web_fetch_20260309`: dynamic filtering and cache bypass.
- `web_fetch_20260209`: dynamic filtering only.
- `web_fetch_20250910`: basic fetch.

Dynamic filtering means that Claude runs code to trim fetched content before it reaches the context window, and it requires Claude 4.6 or later models or Claude Mythos Preview. The version goes in the tool's `type` field:

```python
tools=[{"type": "web_fetch_20260318", "name": "web_fetch"}]
```